To run an agent that must authenticate to its Model Context Protocol (MCP) servers, a Python developer using Claude Managed Agents (beta) brings three existing IDs together: the agent's, the environment's, and that of a vault, meaning a set of credentials registered once in advance. The vault ID goes inside a list. All three are passed as `agent`, `environment_id` and `vault_ids` to the session creation method, `client.beta.sessions.create`:

```python
session = client.beta.sessions.create(
    agent=agent.id,
    environment_id=environment.id,
    vault_ids=[vault.id],
)
```